When a request to `claude-fable-5-2` comes back with a 400 error, one possible cause is a sampling value that Claude Fable 5.2 rejects. The guidance for this model is to leave the sampling parameters out of the request. There are three to remove: `top_k`, `top_p`, and `temperature`. If existing Claude API code sets any of them, delete those fields before pointing it at Claude Fable 5.2.